To keep her evaluation from stalling, the developer of a podcast show-notes generator wrapped each Claude API call in a loop that tried again immediately whenever a request failed. The next run cost far more than expected, and the batch collapsed partway through.

A zero-delay retry loop like hers is worse than having no retry. It multiplies cost invisibly, and a single 429 can end up tearing down the whole batch. Deleting the retries would create a different problem: transient 429 and 529 errors would surface as spurious failures and could make one prompt variant, or one time of day, look worse than it is.

Her harness, the code around the model call, should retry those errors with jittered backoff, meaning a wait before each retry with some randomness added, and it should cap the number of attempts.